A platform engineer has been told to "put guardrails on the coding agent" but doesn't know which human sign-offs must stay or who decides that. He also worries developers will hit an unexplained wall and file tickets.

Anthropic's AI-native SDLC playbook (August 21, 2026) sets an order for approval-gate hooks. First, engineering leadership, together with change management and compliance, lists the human approval gates that must survive. Examples include change management sign-off, release authorization and edits to protected paths. Only then does the platform engineer express each gate as a hook, a script that runs before Claude acts and can allow, ask or block.

For the unexplained-wall problem, the playbook says a block should explain itself: when a hook stops an action, the reason and the route to approval appear in Claude's output. Its example release gate prints "Production deploys need a release authorization."